**Choosing the transcription language for a Zoom RTMS stream**

A client that wants Zoom RTMS transcripts can make two choices during the transcript media handshake: which language to request, and whether Language Identification should run. The Zoom plugin in Anthropic's knowledge-work-plugins repository documents both in its rtms skill's data types reference. The requested, fixed language goes in `src_language`, while the true-or-false setting for Language Identification is named `enable_lid`.